Rahul, a legal operations manager reviewing an onboarding tool for his team, wonders whether a short interview is a corner cut. He assumes that asking everyone everything would produce a more complete record. The cold-start-interview skill in the ip-legal plugin, part of Anthropic's claude-for-legal repository, takes the opposite position and tells Claude to "Branch hard," dropping questions that fall outside the IP areas a user selects.

The skill gives its reason directly: "A well-scoped 3-minute interview with the right fields filled in is worth more than a 15-minute interview with seven placeholders the user skipped because they don't apply." By that measure, the copyright specialist on Rahul's team gets a short interview whose fields all concern her work, while a generalist colleague still gets the full one.